**Q: Our collector tokens rotate, and our OTLP headers helper on Windows is a PowerShell `.ps1`. Claude Desktop re-runs it for fresh tokens, right?**

Not with a `.ps1` file. In Claude Desktop on 3P (third-party deployments), chats, tasks and Code sessions normally run the `otlpHeadersHelper` script, which prints collector headers as JSON, again as tokens rotate. If it fails, they send no telemetry until it works.

The exceptions are SSH sessions, WSL sessions, and any that use the `grpc` protocol or a `.ps1` file. For those, the app runs the script once, at the start. If that run fails, telemetry is sent without the script's headers, and so are the app's own events. On Windows, use an `.exe`, `.cmd` or `.bat` file.